`$stream`, the object that `streamStream()` returns in the Claude Managed Agents PHP SDK (under `$client->beta->sessions->events`), goes straight into a `foreach`. Each iteration yields one event, and the string in `$event->type` says which kind it is. After the loop breaks, `$stream->close()` releases the stream.

```php
foreach ($stream as $event) {
    echo $event->type, "\n";
    if ($event->type === 'session.status_idle' && $event->stopReason->type !== 'requires_action') {
        break;
    }
    if ($event->type === 'session.status_terminated') {
        break;
    }
}
$stream->close();
```